A team that already works in Splunk, Datadog or Grafana, or that relies on its own custom dashboards or on ITSM tools, can bring Zoom quality telemetry into those systems. According to the QSS monitoring guide in the partner-built Zoom plugin for Claude, all of these can be integrated with data from QSS, Zoom's Quality of Service Subscription.